When a response from Claude Opus 5 must run longer than 128K tokens, the synchronous Messages API cannot deliver it, because 128K is its output ceiling for this model. Batch processing allows more. Up to 300k output tokens are available in beta by submitting the work through the Message Batches API and sending the beta header `output-300k-2026-03-24`.